**Briefing: Color Tokens and Dark Mode in the Small-Business Plugin**

HTML artifacts, the pages that skills in Anthropic's small-business plugin publish, take their colors from `small-business/shared/artifact-style.md` in the anthropics/knowledge-work-plugins repository. That file is read before any artifact is built, and it forbids a fresh palette per skill so that all pages look like one product. Colors are tokens, written as CSS custom properties. This excerpt shows part of the house default:

```css
:root {
  --ink: #17211F;
  --paper: #F4F3EE;
  --paper-raised: #FFFFFF;
  --line: #DEDCD1;
  --accent: #0B6B5C;
  --amber: #B9781F;
  --good: #2E7D4F;
  --warn: #B9781F;
  --critical: #B3392C;
}
```

Primary text uses `--ink`, a warm near-black, and the page background is `--paper`. Cards sit on that background in `--paper-raised`, with hairline borders and rules in `--line`. The main accent is a ledger-teal, while `--amber` is a secondary accent that signals "review this." The last three tokens are semantic: `--good`, `--warn` and `--critical` are kept separate from the accent and are never repurposed for branding.

Dark colors are declared twice with identical values. One block sits inside a `prefers-color-scheme: dark` media query and applies unless the root carries `data-theme="light"`. The other targets a root marked `data-theme="dark"`. Abridged to three tokens, the structure is:

```css
@media (prefers-color-scheme: dark) {
  :root:not([data-theme="light"]) {
    --ink: #EDEAE2;
    --paper: #14201C;
    --accent: #4FBFA5;
  }
}

:root[data-theme="dark"] {
  --ink: #EDEAE2;
  --paper: #14201C;
  --accent: #4FBFA5;
}
```

Both dark blocks also redefine the card, border, amber and semantic tokens, so `--critical` becomes #E37B6B and `--good` becomes #6FCB94.